**Choosing between Anthropic's two GitHub Actions for Claude Code**

Tagging @claude in issues and pull requests, with behavior that works out of the box, is the job of the Claude Code action and GitHub app found at anthropics/claude-code-action. Building a custom workflow of one's own on top of Claude Code is a different need. For that purpose there is an action that runs Claude Code inside a GitHub Actions workflow, and its name is the Claude Code Base Action (anthropics/claude-code-base-action).